Ten questions into a test of his travel agency's knowledge bot, Felix sees excellent search scores and is tempted to stop the run and send the numbers to his manager.

The Claude Cookbook's retrieval augmented generation guide (July 2024) shows why that report would be premature. Its recorded Level 3 retrieval run, which re-ranked search results with Claude over 100 questions, printed running averages as it went. After 10 questions, precision was 0.50, recall 0.80 and MRR (mean reciprocal rank) 1.00. After 50 questions, the same averages stood at 0.44, 0.70 and 0.88. The early partial results were higher than the later ones on all three metrics.

Those figures came from older Claude 3 models, with Claude 3 Haiku generating and Claude 3.5 Sonnet judging, and absolute values will differ on current models. Felix lets the guide's Python `evaluate_retrieval` function finish his question set and reports the final averages.